Placing a phone call from a web page that embeds Zoom Phone Smart Embed takes one posted message. The page supplies a `number` and a `callerId`, adds `autoDial: true`, and posts the result to the phone iframe under the type `zp-make-call`. The Zoom plugin's phone skill, in the anthropics/knowledge-work-plugins repository, shows this in its Smart Embed bridge example as a helper called `makeCall(number, callerId)`, with `ZOOM_ORIGIN` set to `'https://applications.zoom.us'`.

```javascript
iframe?.contentWindow?.postMessage({
  type: 'zp-make-call',
  data: { number, callerId, autoDial: true },
}, ZOOM_ORIGIN);
```